**Cross-session peer message previews in Claude Code**

Cross-session peer messages, which one Claude Code session receives from another, started collapsing by default in version 2.1.247 (August 26, 2026). Each appeared as a single-line preview with the sender's name and the first line of the message. Pressing Ctrl+O expanded the full body. The preview had this form:

```
Message from @<sender>: <first line>
```